"Will I come back with anything I can use, or just notes?" A freelance mobile developer asks this before giving up billable time for training, having sat through too many slide-only sessions.

For the "Claude Code: Advanced" workshop, Anthropic makes two specific statements. Participants work in a real codebase the whole time, and they leave with configurations that they can commit to their repositories that same afternoon. The session is hands-on, lasts 90 minutes, and is led by Anthropic's Claude Code specialists.

By Anthropic's account, then, the freelancer would spend the session inside real code and could add the resulting configurations to her own repositories later that day. The workshop is aimed at people who already use Claude Code every day.